**Which uses of Claude Code does Anthropic list for paying down technical debt?**

Anthropic's code modernization page gives five ways that teams use Claude Code to eliminate technical debt faster:

1. Legacy system analysis
2. Systematic transformation
3. Automated testing and validation
4. Security and compliance updates
5. Documentation generation

The list appears under the heading "Using Claude Code for code modernization." It covers examining the old system, converting it to current frameworks, testing refactored code, patching vulnerabilities and writing documentation for code that had none. Anthropic presents these five as descriptions of how teams are using the tool.